The head of engineering at a software company is considering a reorganization of three teams. Finance, HR and the CEO all need something concrete to read and comment on before anyone acts, and he wants an AI agent to do the groundwork.

Plan mode in the Claude Agent SDK, enabled in Python with `permission_mode="plan"` in `ClaudeAgentOptions`, supports a "plan → review → approve → execute" cycle. The agent produces a detailed plan and stops without executing it. Saved to a file, that plan becomes the review artifact that stakeholders read. After approval, a new query with `continue_conversation=True` and without `permission_mode="plan"` executes it.

This cycle suits high-stakes decisions such as organizational restructuring or major infrastructure changes. In the Claude Cookbook chief of staff notebook, the application code saves each plan as a timestamped Markdown file under `chief_of_staff_agent/plans`.